**Q: I learn best from real products. Does any app show all the MCP primitives at once so I can compare them?**

Claude's official interface shows all three core MCP (Model Context Protocol) primitives. The workflow buttons below the chat input demonstrate prompts, the predefined workflows that a user starts. The Google Drive integration shows resources in action, where the application code determines which documents to show and injects their content into the chat context. Tools are at work behind the scenes whenever Claude executes code or performs calculations, and there the model decides to make the call. Comparing the three shows who controls each one: the user for the buttons, the app for Google Drive and Claude for code execution.